**Asking for too much access for a simple counter**

A developer at a garden-center chain wants a small widget that counts organization-wide Claude activity events per day. Her draft key request ticks every available permission, because she isn't sure which one the widget needs.

One scope is enough. The events come from the Compliance API's Activity Feed, and any key that holds `read:compliance_activities` can query it:

```
GET /v1/compliance/activities
```

The key can be a Compliance Access Key (`sk-ant-api01-...`), created in claude.ai with that scope selected, or a Console Admin API key (`sk-ant-admin01-...`) that carries it; a Console Admin API key's scopes depend on when it was created. For a Compliance Access Key, the **Scopes** column in the **Keys** section of the claude.ai API settings page shows whether the scope is there. Claude API keys and Analytics API keys don't work with the Compliance API.